Prompt caching, the Claude API feature that reuses a previously processed prompt prefix to cut cost and processing time, is supported on all active Claude models. The support covers both forms of the feature: automatic caching, enabled by a single top-level `cache_control` field, and explicit cache breakpoints, where `cache_control` is placed on individual content blocks.